**Data retention page in the Claude Console: Compartment ID**

The Data retention page of the Claude Console, at https://platform.claude.com/data-controls/retention, shows a workspace's compartment ID. That ID identifies the workspace in an AWS KMS key policy that limits a customer-managed encryption key (CMEK) to specific workspaces. Choose the workspace from the dropdown menu at the top of the page, then copy the **Compartment ID** value found under **Encryption key**.